A tax-software company keeps two organizations on Claude Platform. One serves customers through its product, and the other powers a coding helper for staff. A developer on the staff tooling side wants Anthropic's safeguards program and is tempted to open the application site from the internal organization just to look around.

That visit can cause trouble. For Enterprise Frontier Safeguards (EFS, in beta) on Claude Platform, a company that serves customers from a separate organization follows this order:

1. Apply in the Verification Portal, Anthropic's application site, from the customer-serving organization.
2. Wait for approval.
3. Link the internal organization.

Opening the Verification Portal from the internal organization before then can block the link, so the developer should stay out of it for now. More generally, Claude Platform lets a company link its other Claude organizations once the application is approved.